`float` embeddings are what Voyage AI sends back when a request leaves `output_dtype` unset. Every value is a 32-bit (4-byte) single-precision floating-point number, the format with the highest precision and retrieval accuracy. Quantization, available on supported models only, converts those values to lower precision: moving to 8-bit integers reduces storage, memory, and costs by 4x, and moving to 1-bit binary values reduces them by 32x.